A recurring job that depends on a file or tool on an employee's computer has two requirements in Claude Enterprise: the machine must be powered on, and the Claude desktop app must be open. Most other recurring jobs continue unchanged once chat and Cowork merge. These are the rules for scheduled tasks after the move to unified Claude.